**Picking policies for a weather lookup and a permanent delete**

Take two new custom tools for a Claude Managed Agents agent, both executed by a client that reads `evaluated_permission` before it runs a call. One fetches the weather. The other deletes a record for good. The weather tool gets the general recommendation for new tools, a `permission_policy` of `auto`. The delete can't be undone, so it gets `always_ask`. That stricter policy also fits tools that need a person's approval, and tools that relayed end-user text alone shouldn't trigger.